A reviewer checking a submission to anthropics/claude-code-playground finds scripts with nothing at the top about ownership or licensing. The author asks what to add, where it goes, and what to do with a JSON file.

The pre-flight checklist, `_template/PREFLIGHT.md`, requires every code file in an entry to carry two lines at the top, written in that file type's comment syntax. In a file that uses `#` for comments, they look like this, with the year filled in:

```
# Copyright <year> Anthropic PBC
# SPDX-License-Identifier: Apache-2.0
```

If the file begins with a shebang line, the `#!` line that names its interpreter, the two lines come after it. Formats with no comment syntax, such as JSON, are exempt. The author adds the lines to each script and leaves the JSON file unchanged.